"If I answer these setup questions wrong, am I stuck with them?" asks a newly hired regulatory counsel at a medical device maker. He has only a rough idea of which agencies his company follows and hesitates to start.

He is not stuck. The setup run by `/regulatory-legal:cold-start-interview`, part of the regulatory-legal plugin in Anthropic's claude-for-legal repository, learns three things: which regulators he actually watches, what "material" means to him, and where his policies live. It writes those answers into a plain-text file, and the plugin reads from that file every time it runs. Any answer he gives can be changed later. The stated aim is that, once setup is done, the plugin's commands work the way he works and not the way a generic template does.